**Is there a way to ask Claude about my meetings? A colleague mentioned something called Fellow, but I don't know where to look.**

The product your colleague meant is Fellow.ai, and it has a listing in the Claude marketplace at claude.com/marketplace/plugins/fellow-ai. Its tagline there reads "Chat with your meetings to uncover actionable insights." You can add it from that same page, which has an "Add to Claude" link that opens in a new tab. Fellow's description on the listing says it links Claude to your meeting ecosystem, so that transcripts, summaries and action items can be reached with questions in natural language.